A project lead at a small biotech receives a table of thirty computer-designed protein binders, ranked by one confidence score. She wants to know what else should be examined before DNA is ordered. The binder-gauntlet skill in Anthropic's anthropics/life-sciences GitHub repository organises its per-design checks into two parts.

Part A is a binding-validation gauntlet of eleven checks: A1 out-of-objective re-prediction, A2 monomer refold, A3 controls, A4 consensus rule, A5 function/epitope test, A6 specificity panel, A7 binding-dead mutants, A8 self-association, A9 native context, A10 pose persistence and A11 physics-lite interface metrics. Part B is a developability profile of ten items, B1 to B10, which runs on CPU. The skill treats a structure predictor's interface confidence as only a first filter.

It installs in Claude Code with:

```
/plugin marketplace add anthropics/life-sciences
/plugin install binder-gauntlet@life-sciences
```